Get Plugin Version is an endpoint of Anthropic's Plugins API that retrieves a single version of a Plugin. The caller either names a specific version by its ID or asks for the Plugin's newest version. The request is a `GET` with both the Plugin and the version in the path:

```
GET /v1/organizations/plugins/{plugin_id}/versions/{version}
```

The Plugins API serves Claude Enterprise organizations only. Claude Platform (Claude Console) organizations and organizations with HIPAA readiness enabled cannot use it.